A `tool_use` / `tool_result` pair appended by the harness delivers an untrusted file to Claude. After the next user message, add an `assistant` message calling a declared file-reading tool, then directly a `user` message with the result. Both stay in place, and each new file version gets a new pair with a new `id`. The alternative is to tell Claude to read the file with a tool, without including its text.

```
user message:      the next user message
assistant message: tool_use block for the file-reading tool, with an id
user message:      tool_result block, tool_use_id matching that id
```